Late in a campaign, an email marketer adds one word to a subject line to lift open rates: "Guaranteed". Her company has never published any promise with conditions or remedies, and she asks whether the word is harmless enthusiasm.

The marketing-claims-review skill, part of the product-legal plugin in Anthropic's claude-for-legal GitHub repository, lists "Guaranteed" among absolute claims, the statements that leave no room for error and that one counter-example makes false. Its rule for this word is narrow: use it only if the company actually offers a guarantee with terms. The reason it gives is that the word creates warranty exposure. Since her company has no guarantee with terms, the subject line does not meet the skill's condition, and the word should come out unless such a guarantee is put in place.